**How to upload a new Plugin version and download an archive of it**

These steps use the beta organization Plugins API on the Claude platform. They assume an organization-owned Plugin, because the endpoint in step 1 adds versions to Plugins of that kind. Replace `{plugin_id}` and `{version}` with the Plugin and the version you are working with.

**Step 1. Upload the files.** Send the new version's files to the Create Plugin Version endpoint.

```
POST /v1/organizations/plugins/{plugin_id}/versions
```

Before uploading, consider whether the version served to members has been pinned. If it has not been pinned, members are served the new version once it is added. If it has been pinned, the new version is added to the Plugin but does not replace the one that members are served.

**Step 2. Look at the versions.** Call List Plugin Versions, which uses the same path with the `GET` method.

```
GET /v1/organizations/plugins/{plugin_id}/versions
```

The order runs from newest to oldest, so the most recent versions appear at the start of the list.

**Step 3. Download the archive.** The Download Plugin Version Archive endpoint returns the `.zip` archive for a single version.

```
GET /v1/organizations/plugins/{plugin_id}/versions/{version}/content
```

The archive arrives exactly as it was stored. One condition concerns Plugins from members' personal plugin marketplaces: downloading them can be recorded on the Compliance API activity feed.